`microsoftAuthBroker` set to `auto`, the default in Claude Desktop on 3P, lets the local Microsoft 365 connector fall back from the OS identity broker to the system browser. The fallback happens when a brokered attempt hits an error that the broker cannot recover from, and the connector remains on the browser flow until Claude Desktop restarts. On tenants that require a compliant device, tool calls then fail with `AADSTS53003` unless the browser itself carries the device identity. Correct the broker requirement behind the fallback, then restart the app.